# Why `leftClick` is the wrong name

Following house style, a developer of a furniture-store checkout tester writes a TypeScript method `leftClick(x, y)` for Claude to use.

That shape doesn't match the browser toolset, which is in beta in the Anthropic Python and TypeScript SDKs. A driver for Claude's browser use tool subclasses `BetaAbstractBrowserToolset20260801`, and each member method (one browser action) receives two arguments: a `BetaToolsetCallContext` and a typed input object for that action. TypeScript members are declared `protected override async` and keep names such as `left_click`, underscore included. Here `backend` is the developer's browser wrapper:

```typescript
protected override async left_click(
  ctx: BetaToolsetCallContext,
  input: BetaBrowserLeftClickInput
): Promise<void> {
  await this.backend.click(input.target, input.tab_id);
}
```

Python members follow the same two-argument pattern:

```python
def navigate(
    self, context: BetaToolsetCallContext, input: BetaBrowserNavigateInput
) -> BetaBrowserNavigateResult:
    ...
```